"Go ahead and spend that much money and time on the tests," says the owner of a Claude API workload who wants many speedups compared on an eval. That reply settles what the experiments may consume. It says nothing about how much each task may cost under a faster setup. In a measured latency search, the first amount is called the budget for measuring and the second is the cost limit per task, and a yes to the first is never read as an answer about the second.